SEP-2577, the Model Context Protocol (MCP) proposal created 2026-04-14 and now Final, deprecates four capabilities. `ClientCapabilities.roots` is the client capability for listing roots. `ClientCapabilities.sampling` is the client capability for LLM sampling. `ClientCapabilities.tasks.requests.sampling` is the task-augmented sampling sub-capability. `ServerCapabilities.logging` is the server capability for log messages. Each is marked `@deprecated` in the schema and remains defined there during the deprecation period, with capability negotiation unchanged.